**How do I tell apart the ways a Managed Agents workflow can fail? I'm seeing `unknown_error` on some runs and `program_error` on others, and sometimes no run at all.**

In Claude Managed Agents dynamic workflows (beta), timing and cause separate these cases. If the server refuses a workflow at the start, you get a `workflow_run.error` event and no run is created.

After the start, two results apply:

- `result.error.type: "unknown_error"` means the run went over one of the server's other workflow limits, beyond the thread, lifetime and open-run limits that have their own error types.
- `result.error.type: "program_error"` means the workflow was found to break a rule for workflows that is not a limit.

In both cases a `workflow_run.error` event comes before the run ends.